**Push events** is the GitLab webhook option to turn on when you add a webhook by hand for an organization's plugin marketplace sync on claude.ai. After entering the URL and token from Claude under **Settings > Webhooks** in the GitLab project, turn on **Push events** and save the webhook. The marketplace then syncs when someone pushes to the project's default branch; pushes to other branches don't start a sync. Syncing from GitLab relies on a GitLab configuration, which is in public beta.